**Q: Besides volume and the current song, does the Sonos plugin for Claude have anything for looking up my favorites or settings like shuffle?**

It does. The Sonos listing in the Claude marketplace includes these five lookup tools, all starting with `get_`:

- `get_registered_music_services`
- `get_sonos_favorites`
- `get_sonos_playlists`
- `get_shuffle_repeat_crossfade`
- `get_night_sound_and_speech_enhancement`

The first three are named for what the plugin can play from: music services, Sonos favorites and Sonos playlists. The remaining two are named for settings, with shuffle, repeat and crossfade in one tool and night sound and speech enhancement in the other. These five appear alongside other `get_` tools on the listing, such as `get_now_playing` and `get_group_volume`.